**Seeing sessions by directory**

When you have Claude Code background sessions in several directories and would rather see them arranged by location than under state headers like `Working` or `Completed`, agent view can regroup the list by directory. Claude Code remembers the selection between runs, so you set it once. The shortcut is `Ctrl+S`, pressed in agent view, the research-preview screen that `claude agents` opens.